**Q: Azure SQL Developer plugin: it only helps the agent start the database container, right?**

No, running the engine is only the first item on the list. Azure SQL Developer is the Azure SQL Database engine running locally in a container, and Microsoft's plugin of that name provides agent skills for it. According to its listing in the Claude plugin marketplace, the plugin teaches an agent seven things: to run the engine, connect to it, migrate, scaffold, build RAG (retrieval-augmented generation), wire CI (continuous integration), and go local-to-cloud. That scope, as the listing describes it, extends from the local container through to the cloud.